Reading a plugin marketplace in a child organization, rather than in the organization where the key was created, takes a particular kind of key. It must carry `read:org_audit` or `read:compliance_org_data` (the latter only while the Compliance API is enabled) and must have been created for all of the parent organization's linked organizations. The caller identifies the child by UUID or by `org_`-prefixed ID. That value goes in the optional `organization_id` query parameter of Get Plugin Marketplace, part of the Claude API's beta Plugins API for Claude Enterprise organizations.